A use case that matches an EU AI Act Article 5 prohibited practice gets a stop flag and is handed to the governance team's prohibited-practice workflow, and its inventory record receives the tier value `prohibited`. Claude is given these three instructions by `/ai-inventory`, the skill in the ai-governance-legal plugin that tracks each AI system's role and risk tier. The skill's Article 5 list is a set of summaries that must be verified against the current text of the Act.